Anthropic's 1-in-20 threshold for adopting the 1-hour prompt cache sits above the calculated break-even, which is about 1 paused turn in 30 on Claude Sonnet 5.5 and Claude Opus 5.5, so it leaves a margin. Measured on Claude Sonnet 5.5, the 5-minute and 1-hour settings cost about the same at 1 paused turn in 20, within run-to-run variation, and the 5-minute setting cost 54% more at 1 in 10. Other Claude models break even in the same range by price: cache-write multipliers are shared across current models, and a cache read costs a tenth of the input price at most.